Quick entry in Claude Desktop is currently a macOS-only feature. It gives Mac users on the Free, Pro, Max, Ultra, Team and Enterprise plans shortcut access to Claude from any app, along with screenshot capture, application window sharing and voice dictation. The limit concerns this feature and not the whole app: Claude Desktop remains accessible to Windows users, who use it without any of the quick entry features.